The portfolio-rebalance-review skill in Anthropic's Claude for Financial Advisors plugin requires its review file to be written in the advisor's voice or in none. Claude never appears as "I", "me" or "my", either in the drift analysis or in the rebalance rationale memo. The memo is a books-and-records item that other people read without the conversation around it. The chat close is a message rather than part of the file, so the rule does not cover it.